Moving the last workspace off your own bucket doesn't end your obligations in the Enterprise Frontier Safeguards beta. Both the bucket and Anthropic's access to it must stay in place, and Anthropic goes on checking it once a day. A failed check won't alter the label at this stage, though it usually still produces an email. The Claude Console names this state **Draining**, and the Admin API gives an Amazon S3 bucket in it the `status.type` `draining`.